A university IT technician wants a plain record of things that happen in the department's Zoom account, written to a log file as they occur. The script never has to ask Zoom for anything or change anything, and he would like to avoid handling tokens.

Zoom Marketplace has an app type for this, called Webhook Only. The App Types reference in the partner-built Zoom plugin for Claude (Anthropic's knowledge-work-plugins repository) describes it as event notifications only: the app receives events, makes no API calls and needs no OAuth tokens. According to the reference, it is best for event logging and for triggering external workflows.

The technician's log is the first of those uses, so he creates a Webhook Only app and records the events it receives. The limit to remember is that this app has no API access, so it cannot call Zoom back for further data.